As a feature of self-hosted Claude Managed Agents, idle cleanup removes a session's `/workspace` files after the session sits idle for a set time. It can remove files that you still need in two situations: on release 0.17.x or earlier, and after any database restore. Turn it off whether you roll back by redeploying the old release or by restoring a backup. A redeploy is no exception, since it can end in a restore.